**Q: Wouldn't it be quicker to give Claude Cowork the job title and let it draft the spec? Being interviewed first seems like extra work.**

A title alone leaves Claude Cowork guessing. Saying "Walk me through the intake" makes the conversation itself the deliverable, so the role spec is built from your answers as the hiring manager and not guessed from a job title. Pair that with "Push back where I'm vague." This line gives Cowork permission to do what a good recruiter does, such as noticing when "strong communicator" needs to become a testable signal. Both phrases are part of Anthropic's recommended prompt for opening a role, a use case estimated at 10 minutes.